**Q: How do I save a Claude Code conversation to a text file? I tried exporting to the same filename twice and expected it to overwrite.**

Use `/export`. With no argument, it opens a menu where you can copy the current conversation to your clipboard or save it as a plain-text file. Adding a filename bypasses the menu, and Claude Code writes straight to that file:

```text
/export auth-notes.txt
```

On Claude Code v2.1.327 or later, the file you name can't already exist, so a second export needs a new filename. The result is a rendered transcript meant for a person to read, not structured data for a script.